The Managed Agents beta header, `managed-agents-2026-04-01`, belongs on requests that use self-hosted sandboxes in Claude Managed Agents. A self-hosted sandbox moves an agent's tool execution out of Anthropic-managed cloud sandboxes and into infrastructure you control, while Anthropic keeps running the agent. Beta headers give access to experimental features and new model capabilities before they become part of the standard API, and self-hosted sandboxes have beta status on every model.

```text
managed-agents-2026-04-01
```